**Looking for `timeout_error` in `result.type` after a run hit its lifetime, but it just says `error`. Where's the reason?**

One level deeper. When a Claude Managed Agents (beta) workflow run ends in failure, the `result` on `workflow_run.status_ended` contains a nested `error` object:

```json
{"type": "error", "error": {"type": "timeout_error", "message": "..."}}
```

The specific cause is the inner `type`, and the `message` beside it is safe to log. Build fallbacks at both levels. If `error.type` holds a value your client doesn't recognize, still treat the run as having failed with an error. If `result.type` is unfamiliar, treat the run as one that ended some other way.